Eighteen of 25 use cases recommended by Claude Tag worked with no further setup and became a law firm's rollout plan, according to the firm's co-founder and CTO. He had requested recommendations for each team, and the list arrived within fifteen minutes, after Claude read through Slack channels, Linear issues, Notion SOPs, Drive and Metabase dashboards. The firm is Moritz and the CTO is Stefan Mandaric, whose account appears in Anthropic's Claude Tag guide for startups.